# Upgrade checklist: moving the Anthropic CLI from 1.43.0 to 2.13.0

This checklist covers selected changes for a team whose scripts run the Anthropic CLI (`ant`) 1.43.0, released 2026-10-19. That starting version already had workspace rate-limit updates in the Admin API.

- [ ] **Test against the breaking change.** Version 2.0.0 (2026-10-21) added support for API version `2026-10-21`, and this was marked as breaking. Run existing scripts on the new version before rolling it out.
- [ ] **Revisit spend limit listings.** Also in 2.0.0, list spend limits gained the `workspace_id` filter and the `usage_tier` scope type.
- [ ] **Look for a `BAGGAGE` variable.** Starting with 2.9.0 (2026-11-10), the CLI read OpenTelemetry baggage, context that accompanies a trace, from that environment variable. While tracing is on, API requests send its value in the `baggage` header, just as they continue the trace in `TRACEPARENT`. Confirm that any value already set is one you want sent.
- [ ] **Review webhook coverage.** Version 1.44.0 (2026-10-20) added org webhook endpoints and user profile enforcement events. Version 2.11.0 (2026-11-17) added events for external key failure and recovery.
- [ ] **Track what is beta.** The `billing_policy` request parameter received beta support in 2.11.0, and 2.13.0 (2026-11-23) added External Storage to the Admin API beta.
- [ ] **Tell administrators about new tasks.** Signing organization members out everywhere was added in 2.7.0 (2026-11-05). Claude Code managed settings joined the Admin API coverage in 2.12.0 (2026-11-19).